A newsroom tool has an editor agent that sends a draft to a fact-checking helper. When the helper flags a shaky statistic, the editor needs to ask which source it relied on. The developer's current setup starts a new helper for each question and pastes the earlier exchange back in. She also has no view of what the helper did.

Subagents in Claude Managed Agents (beta) address both problems. A subagent is an agent that receives tasks delegated by the session's agent, and the delegating agent itself determines what happens next after reading a report. Each subagent works in its own session thread, which the developer can list and stream to watch the fact-check unfold. That thread stays available until she archives it, so the editor agent can send the same fact-checker follow-up messages. She should hold off archiving the thread while more questions are likely.